Caylent Accelerate, the agentic delivery system from the AWS consultancy Caylent, first ran on a homegrown harness. That version proved the concept, but its custom orchestration code was brittle, hard to maintain and slow to extend. Caylent rebuilt Accelerate on the Claude Agent SDK, a collection of tools for building agents on top of Claude Code, and in doing so adopted the same agent loop and tool infrastructure that powers Claude Code.